The financial/fintech overlay in the launch-review skill of Anthropic's product-legal plugin (claude-for-legal repository) lists the regimes Claude is to surface when a launch involves that sector. They are GLBA (NPI, Safeguards Rule, Reg P), state money transmission licensing (MTLs across about 50 states plus DC), CFPB UDAAP, state UDAP, and bank-partner sponsorship requirements with "true lender" exposure. Two entries are conditional: Reg E / Reg Z where applicable, and FINRA if brokerage is involved.